# How to locate a Claude Code warning you missed

Claude Code shows warnings in several places. Work out where and when yours appeared, then follow the matching steps.

**A short-form configuration warning appeared below the prompt**, such as `this model isn't recognized`:

1. Run `/notifications` to read its full text, if your session has that command.
2. If the warning came from an earlier session and `/notifications` leaves it out, run `/status` and check the **System diagnostics** section.

**A warning was given at startup in an interactive session:**

1. Look at the rows under the startup banner. Some warnings about permission rules appear there, for example `⚠ Deny rule Bsh matches no tool · check for typos`.
2. If it isn't there, check the debug log. Claude Code keeps this log only in debug mode, so relaunch from your shell with a file path of your choice and then open that file:

```bash
claude --debug-file ./claude-debug.txt
```

**A warning was given at startup in non-interactive mode:** with text output, and outside a background session, read stderr.

**You run a version before v2.1.305:** check stderr in interactive sessions too. In those versions, the permission-rule warnings that now show as rows below the banner were also found on stderr.

**The warning concerns your transcript:** session saving warnings stay on a persistent line below the input box when Claude Code isn't saving the session transcript. You can keep working, but the session may not turn up in `--resume` afterward.